Ahead of the winter season, a ski resort wants to upgrade its trip-planning chat on Amazon Bedrock from Claude Sonnet 5.5 to Claude Sonnet 5.6. The chat relies on the API to condense long conversations, so the developer checks whether that carries over.

On Amazon Bedrock it is not listed for the newer model. Threshold compaction, the Messages API beta that summarizes older context at a token trigger, has a shorter list there than on Amazon Bedrock (bedrock-runtime). Amazon Bedrock covers Claude Opus 5.5, 5, 4.8 and 4.7; Claude Sonnet 5.5 and 5; Claude Haiku 5.5; Claude Fable 5.1 and 5; and Claude Mythos 5.1 and 5. Missing are Opus 5.6, Opus 4.6, Sonnet 5.6, Sonnet 4.6, Fable 5.2 and Mythos 5.2.

The resort can keep Sonnet 5.5, or use bedrock-runtime, which lists Sonnet 5.6.